Skills for the Claude API (beta) are packages of instructions, executable code and resources, and they include helper scripts that are known to work. The Claude Cookbook tutorial of October 14, 2025, whose Python examples use `claude-sonnet-4-6`, lists three benefits that follow. Reliability improves because the scripts are already proven. Time is saved because Claude applies established code patterns instead of generating code from scratch. The results are more consistent and more professional.